A founder preparing his first outbound campaign wonders how much of the business world Claude could look up for him, and whether he would need a string of separate requests to get anything done.

The listing for the ZoomInfo plugin in the Claude plugin marketplace addresses both points. It introduces GTM AI, which it calls "the agent-native interface to ZoomInfo." GTM stands for go-to-market. By the listing's description, GTM AI connects Claude to "verified intelligence on 100M+ companies and 600M+ contacts," and those figures and the word "verified" are the listing's own claims.

As for effort, the listing says go-to-market work can be run from a single prompt. The founder, who needs a ZoomInfo account, could type one of its sample requests, such as "Research Acme Corp and map the buying committee for a security deal."